**Q: Our whole engineering org reaches Claude through one Claude apps gateway. Is there a way to stop a single person from burning through our budget?**

Yes, use the gateway's spend limits. They cap how much each developer can spend through the Claude apps gateway in a day, a week, or a month. Even though everyone shares one credential, you can put a ceiling on an individual developer, on the members of a group, or on the whole organization as a default.

You set the caps through an admin API that the gateway serves, and the gateway enforces them live on inference requests. Once a developer passes a cap, the gateway answers their following requests with `429` until an admin raises the cap, or until it resets if it's above $0.